**`serveStdio(createServer)` in MCP TypeScript SDK v2**

`serveStdio` is a function exported from `@modelcontextprotocol/server/stdio` in v2 of the Model Context Protocol (MCP) TypeScript SDK. It receives a factory function, named `createServer()` in the SDK v2 guide of Anthropic's mcp-builder skill. That factory constructs an `McpServer` (imported from `@modelcontextprotocol/server`) with a `name` and `version`, registers tools on it and returns it.

```typescript
import { McpServer } from "@modelcontextprotocol/server";
import { serveStdio } from "@modelcontextprotocol/server/stdio";

function createServer(): McpServer {
  const server = new McpServer({ name: "example-mcp-server", version: "1.0.0" });
  // register tools on server here
  return server;
}

serveStdio(createServer);
```